**My laptop is on one time zone, but I work with a team in Dublin. Can Claude Code display their time without me touching the system clock?**

Yes, through the `timeZone` setting, available in Claude Code v2.1.257 or later. Give it an IANA time zone name, such as `"UTC"` or `"Europe/Dublin"`, in a settings file:

```json
{
  "timeZone": "Europe/Dublin"
}
```

It affects the times governed by the `timeFormat` setting, such as the turn duration message and the transcript viewer timestamps. Two cases leave you without Dublin time. If `timeFormat` is `"24-hour-utc"`, times remain in UTC and `timeZone` is ignored. If Claude Code doesn't recognize the name you entered, it falls back to your system time zone, which is also what you get by default when the key is unset.